**`claude-lock.json` and boot requirements in the copilot-kit-ag-ui demo**

`claude-lock.json` is the file produced by `ant apply agents environments`, and it is one of two ways to give the copilot-kit-ag-ui demo server (Anthropic's claude-quickstarts repository) the agent identity it needs at boot. The alternative is the three ID environment variables, shown here with stub values:

```sh
ANTHROPIC_ENVIRONMENT_ID=env_x
ANTHROPIC_AGENT_ID=agent_x
ANTHROPIC_AGENT_VERSION=1
```

If the file and the variables are both missing, the server fails to boot, and that failure is deliberate.